**`az keyvault key set-attributes` for an existing CMEK key**

`az keyvault key set-attributes` prepares an Azure Key Vault key that you already own for use as a customer-managed encryption key (CMEK) with Claude Platform or Claude Enterprise. Run in the Azure CLI or Cloud Shell, it adds the organization tag and restricts the key to `wrapKey` and `unwrapKey`.

```bash
az keyvault key set-attributes \
  --vault-name <your-vault-name> \
  --name <your-key-name> \
  --ops wrapKey unwrapKey \
  --tags anthropic-org-<ORGANIZATION_UUID>=true
```

The command stands in only for key creation. Creating Anthropic's service principal and assigning its role are still necessary.